**Is there an API call that shows which encryption keys and storage buckets my Google Cloud project uses for Claude?**

Yes. The Claude API has a beta endpoint, Get Google-Managed Project Data Controls:

```
GET /v1/organizations/providers/google/projects/{project_number}/data_controls
```

It returns the project's encryption keys and storage buckets for Claude on Google Cloud's Agent Platform, along with a status for every region. The call works only for a project that your organization has proved it owns. Because the endpoint is in beta, send `google-managed-data-controls-2026-09-01` in the `anthropic-beta` header, and put the project's number, such as `123456789012`, in the path.